**Q: I'm using skill-creator somewhere with no display, so a browser can't pop open. How do I review the eval results and get my feedback back to Claude?**

Use static mode. For Cowork or headless environments, where `webbrowser.open()` is not available or there is no display, Anthropic's skill-creator skill (claude-plugins-official repository) runs its viewer script `generate_review.py` with `--static <output_path>`. That option writes a standalone HTML file instead of starting a server. When you click "Submit All Reviews" in that page, your feedback is downloaded as a `feedback.json` file. One step remains after the download: `feedback.json` has to be copied into the workspace directory, where the skill's test results are kept, so that the next iteration picks it up.